**`client.beta().tunnels().certificates()` in the Anthropic Rust SDK**

`client.beta().tunnels().certificates()` is the beta accessor in the Anthropic Rust SDK for the certificates that belong to a tunnel. Every endpoint it calls starts with `/v1/tunnels/{tunnel_id}/certificates`. Its four methods are `create`, `retrieve`, `list` and `archive`, and it has no `delete`. Awaiting `list` gives `Page<BetaTunnelCertificate>`, and the remaining three give `BetaTunnelCertificate`.

```text
create(CertificateCreateParams)      POST /v1/tunnels/{tunnel_id}/certificates
retrieve(CertificateRetrieveParams)  GET  /v1/tunnels/{tunnel_id}/certificates/{certificate_id}
list(CertificateListParams)          GET  /v1/tunnels/{tunnel_id}/certificates
archive(CertificateArchiveParams)    POST /v1/tunnels/{tunnel_id}/certificates/{certificate_id}/archive
```